**`pg_blocking_pids(pid)`**

`pg_blocking_pids(pid)` gives you the `pid` of a transaction that blocks the database migration in self-hosted Claude Managed Agents. Apply it to the waiting migration's row in `pg_stat_activity`. It's the fallback: use it if the lock message in the migration log contains no `pid`. With the value in hand, `SELECT pg_terminate_backend(<pid>);` ends the blocking transaction. That discards the transaction's uncommitted work, so letting it finish is better when you can.